A contact center director hears complaints from three directions at once: phone calls, text conversations and visitors on the company website. She wants to look at all of it in the assistant she already works in, and to spot patterns or looming problems.

InfiniteWatch MCP is a connector listed in the Claude marketplace for this kind of work. It brings customer interaction data and operational context from voice calls, text conversations and web sessions directly into Claude. Its listing describes the purpose as analyzing customer interactions, identifying trends and uncovering operational risks with InfiniteWatch in Claude.

The director would add it from the marketplace page with the "Add to Claude" button. The three channels she cares about, calls, texts and web sessions, are the ones whose data the connector brings into Claude.